`morning-plant-pulse` is the overnight reporting skill in Anthropic's Claude for Manufacturing plugin, a reference implementation that is not actively maintained. It joins the previous night's planning, production and maintenance exports into a morning production report. When the export folder is not available, the skill instructs Claude to run connector-only, drawing on the systems that are connected, and to name every tab it could not build. Its rule for that case reads: "Never treat a missing tab as empty."